**Our monitoring paged me about AccessDenied entries in CloudTrail right after an admin clicked Verify on our KMS key in Claude. Should I start loosening the key policy?**

Leave the policy as it is. Whenever Claude checks a customer-managed encryption key (CMEK) held in AWS KMS, that check writes four access-denied errors to AWS CloudTrail. They are a normal by-product of the check and don't indicate a misconfigured key.

Judge the setup by what Claude reports instead. On Claude Platform, the **Encryption keys** list in the Claude Console shows **Connected** when the check passes and **Connection failed** when it doesn't. Because another four errors arrive with every check, it makes sense to filter them out so that routine verification stops paging you.